Deleting a Zoom meeting or webinar summary appears under just one of the three classic `meeting_summary` OAuth scopes listed in the Zoom plugin for Claude. Neither `meeting_summary:read` nor `meeting_summary:read:admin` includes Delete a meeting or webinar summary. The scope that does is `meeting_summary:master`, whose description is "View and manage sub account's user meeting summaries". Besides deletion, it covers getting a meeting or webinar summary and listing an account's meeting or webinar summaries.